**When did Claude 1 and Claude Instant go away, and how much warning was there?**

*I'm writing up the history of an old integration of ours and can't remember when the first-generation Claude models stopped being served.*

Both families were retired on November 6, 2024, on Anthropic-operated platforms such as the Claude API. Anthropic had notified developers using the Claude 1 and Claude Instant models on September 4, 2024, so a little over two months passed between the announcement and the retirement. In Anthropic's model lifecycle terms, "retired" means that a model is no longer available for use and that requests to it fail. Partner-operated platforms such as Amazon Bedrock set their own retirement schedules, so use these two dates only for the Anthropic-operated side of your timeline.